`TUNNEL_TOKEN` is the environment variable that cloudflared, Cloudflare's tunnel agent, receives in a Docker Compose deployment of MCP Tunnels (private beta). Export it from the provisioned `tunnel-data/` directory and then start the stack:

```shell
export TUNNEL_TOKEN=$(sudo cat tunnel-data/tunnel-token)
docker compose up -d
```

For a multi-VM deployment, copy the `mcp-gateway/` directory to each host, because one tunnel token and one set of certificates work across all replicas. Since `tunnel-data/` contains both the CA private key (`ca.key`) and the tunnel token, consider moving those two items to secure storage.